A portfolio analyst supports advisors whose account data lives in different systems, and he needs to know which link supplies which numbers.

Five connectors listed for Anthropic's Claude for Financial Advisors plugin cover portfolio and custodial data. Schwab brings custodial data: accounts, balances, positions and their lots, transactions, and alerts. Addepar gives governed access to portfolio data, analytics and workflows across public and private markets. Envestnet Tamarac brings portfolio and performance reporting, including reconciliation status. Orion Advisor Solutions brings reporting from Orion Connect and client records from Redtail CRM. Black Diamond lets advisors spot clients out of tolerance and surface tax loss harvesting opportunities, and it generates client reports, tasks and rebalance sessions with the advisor's approval.

For lot-level positions he looks to Schwab, and for reconciliation status he looks to Tamarac.